A product manager at a meal-kit company has forty pages of interview notes and no idea how to sort them into a few clear themes. The synthesize-research skill in Anthropic's product-management plugin (GitHub repository anthropics/knowledge-work-plugins) describes a method for this called affinity mapping, a collaborative way of grouping research observations. It has five steps:

1. Capture each distinct observation, quote or data point as a separate note.
2. Cluster related notes together by similarity.
3. Label each cluster with a descriptive name that captures the common thread.
4. Organize clusters into higher-level groups if patterns emerge.
5. Identify themes, which the clusters and their relationships reveal.

She can bring her notes to the skill by pasting them or uploading the files after invoking it with her topic:

```
/synthesize-research why new subscribers cancel
```